**What does the body look like when I send a chat message to a Managed Agents session?**

*I've created a session and just want to say hello to the agent. What JSON do I send?*

Claude Managed Agents (beta) takes input through the SendEvents request. Its body is an object with one `events` array, and your message goes inside that array as an event of type `user.message`:

```json
{
  "events": [
    {
      "type": "user.message",
      "content": [{ "type": "text", "text": "Hello" }]
    }
  ]
}
```

The `content` field here is itself an array holding a text block. In the Python and TypeScript SDKs the matching method is `client.beta.sessions.events.send`, which sets the `managed-agents-2026-04-01` beta header automatically.